# Briefing: MCP OAuth credentials in the Anthropic Terraform provider

**Context.** The Anthropic Terraform provider, installed from the source address `anthropics/anthropic`, is public beta software. Given the one argument that it requires, the String `vault_id`, its `anthropic_beta_vault_credentials` data source lists the credentials held in that vault. OAuth settings for an MCP server appear, read-only, under `items.auth.mcp_oauth`.

**Top level of `mcp_oauth`.** The server that the credential authenticates against is given by `mcp_server_url`, which is a Sensitive String. The `expires_at` attribute states in RFC 3339 format when the access token expires, and it is absent if the expiry isn't known. The `refresh` attribute carries the refresh token configuration, provided the credential supports token refresh.

**Inside `refresh`.** Five attributes describe how a new access token is requested:

- `client_id` is the OAuth client ID used when refreshing the access token.
- `resource` is the OAuth resource indicator.
- `scope` is the OAuth scope for the refresh request.
- `token_endpoint` is the URL used to refresh the access token, and it is a Sensitive String.
- `token_endpoint_auth` is a nested attribute.

**Inside `token_endpoint_auth`.** The nested attributes at this level are `client_secret_basic`, `client_secret_post` and `none`.

**Sensitive values.** Two URLs in the `mcp_oauth` tree are marked Sensitive: `mcp_server_url` and `refresh.token_endpoint`.